A logistics company wants its route-planning agent to execute scripts on the company's own servers, next to its dispatch systems. The platform engineer assumes the container will arrive already locked down, as it did in the hosted prototype.

That assumption holds only for a Claude Managed Agents `cloud` environment, where Anthropic takes care of the container's lifecycle, hardening and networking. An environment created with `config.type: "self_hosted"` moves tool execution to infrastructure the company controls, and those three jobs move with it.

The engineer should run the container as a non-root user, make the root filesystem read-only, and drop Linux capabilities. Outbound traffic from the sandbox is whatever the company's VPC or firewall permits, with no default restriction, so those rules have to be written too. `web_search` and `web_fetch` sit outside those rules, because both tools run on Anthropic's servers.